**Minimum Windows version for Claude Desktop**

*Q: I'm new to this. My old Windows 10 PC has Claude Desktop but doesn't seem to get newer versions. Is my Windows too old?*

It might be. Claude Desktop v3.1623.0 (2026-10-20) changed the minimum Windows version to Windows 10 version 2004, which is build 19041. Compare your PC's Windows version or build number with those figures.

If your Windows is older than that, you keep the version of Claude that is already on the PC. Version 3.1623.0 and the releases under that requirement need Windows 10 version 2004 or newer. One exception was noted with this release: the Microsoft Store version of Claude was unchanged.